**`chats_count` can count sessions**

`chats_count` is a project field in the Compliance API for Claude Enterprise organizations. On a project in the new projects experience (`is_coordinated` is `true`), the number refers to remote sessions, the sessions in which Claude runs that project's work. Such a project holds remote sessions instead of chats, so no chats are being counted. The value stops at 5,000 sessions.